**Do I have to write a temp file before uploading?**

*My Rust app generates PDFs in memory. As far as I can tell, the Claude Files API upload wants a path, so I've been writing each one to a temp directory and calling `Upload::from_path`. It feels clumsy. Is there no way around it?*

The temp file is unnecessary. The Anthropic Rust SDK has `Upload::from_bytes` for uploading from memory. It takes the bytes and a filename, and you follow it with the same `content_type()` call that you already use after `Upload::from_path`:

```rust
use anthropic::Upload;

let upload = Upload::from_bytes(bytes, "report.pdf").content_type("application/pdf");
let file = client.files().upload(upload).await?;
```

Here `bytes` holds your generated PDF and `"report.pdf"` is the filename you give it. The upload step through `client.files()` stays as it was.